A developer who wants shallower thinking from Claude Opus 5.5, Claude Opus 5.6 or Claude Sonnet 5.6 might first try a small `budget_tokens` value, or `thinking={"type": "disabled"}`. The Claude API rejects each of those with a 400 on these three models, where thinking is always on. Depth is adjusted through `output_config.effort` instead, here lowered in the Python SDK:

```python
response = client.messages.create(
    model="claude-opus-5-6",
    max_tokens=16000,
    output_config={"effort": "low"},
    messages=[{"role": "user", "content": "Suggest a title for this post"}]
)
```